The active user definition in the Claude Enterprise Analytics API has three conditions, and meeting any one of them makes a user active for that day:

- The user sent at least one chat message in Claude.
- The user had at least one Cowork session with tool use or message activity.
- The user had at least one Claude Code session, local or remote, that was associated with the Claude Enterprise organization and included tool use or git activity.